**Q: I'm writing my first Agent Skill, one that produces analysis reports. What does an output template actually look like inside SKILL.md?**

Give it a heading, add one line telling the agent to use it, and then show the structure in a markdown block with placeholders. Here is an example for an analysis report:

````markdown
## Report structure

Use this template, adapting sections as needed for the specific analysis:

```markdown
# [Analysis Title]

## Executive summary
[One-paragraph overview of key findings]

## Key findings
- Finding 1 with supporting data
- Finding 2 with supporting data

## Recommendations
1. Specific actionable recommendation
2. Specific actionable recommendation
```
````

The template has a title placeholder, a one-paragraph executive summary, bulleted findings backed by data, and numbered recommendations that are specific and actionable. The introductory line lets the agent adapt the sections to the analysis at hand.